**I need the `tkey_` IDs for our Claude Enterprise tag keys. Quickest way with the Python SDK?**

List the tag keys, which are the categories such as `cost_code` that project tags report on, and print each name with its ID:

```python
client = anthropic.Anthropic()

for tag_key in client.beta.organization.apps.project_tag_keys.list():
    print(f"{tag_key.key}: {tag_key.id}")
```

The call returns your organization's active tag keys, newest first. This code reads the credential from the `ANTHROPIC_API_KEY` environment variable, so put an Enterprise Admin API key there, with the `read:project_tags` scope that `GET` requests need. Project tags are in beta. The SDK sends the `ce-project-tags-2026-10-09` beta header for you, and you need the latest SDK version.